The planner agent in Anthropic's road trip planner quickstart is a Claude Managed Agents `multiagent` coordinator whose roster has one entry, a reviewer agent running Opus. After drafting an itinerary, the planner spawns the reviewer as a thread in the same session, messages it the draft and waits for the critique. The exchange shows up as ordinary session events on the stream that the chat already renders:

```
session.thread_created
agent.thread_message_sent
agent.thread_message_received
```